A Windows administrator notices that a workflow script path beginning with `\??\` is refused by Claude Code after an update, and he asks whether that is a bug.

It is a deliberate security change in Claude Code 2.1.234. Paths of that form belong to the Windows NT namespace, and five kinds of file access now reject them: remote file reads, session restore, CLAUDE.md includes, workflow scripts and file uploads. Anthropic's changelog describes the change as hardening the remaining pre-approval file accesses against the NTLM credential-leak vector.

The same release changed one instruction as well. In Claude Code, Claude is now told to use the account email only to identify the user, and not to send it to unrelated services unless the user asks.